500 Internal Server Error has no fixed retry rule in the Compliance API. The decision depends on the `x-should-retry` response header, so a client checks that header before making another attempt. This sets 500 apart from 400, 401 and 403, which call for a fix before resending, and from 429, which is retried after the seconds given in `retry-after`.